Nobody at the regional ferry operator remembers when the link between claude.ai and the private timetable server was built. Before changing anything, a new infrastructure developer wants to know whether it dates from the early trial period.

The link is an MCP tunnel in Claude Enterprise, the feature that serves a private Model Context Protocol (MCP) server to members as a custom connector. The tunnel's own page in claude.ai settles the question. A research preview tunnel shows one of three signs there:

- a **Beta** badge,
- **Beta token**,
- no **Connect tokens** section.

Any single sign is enough. The ferry operator's page has no **Connect tokens** section, so this is a research preview tunnel. The developer reads the "Upgrading from research preview" guidance first, and the organization asks its Anthropic account team for access, which research preview organizations still need before they upgrade.